# How to Read a Report from the LSEG Plugin's `/analyze-fx-carry` Command

The LSEG Financial Analytics Plugin, a partner-built plugin in the GitHub repository anthropics/financial-services, includes `/analyze-fx-carry` for evaluating carry trades on a currency pair. Its output format is prescribed, so a reader can work through the report in a set order.

**1. Start with the opening lines.** The command tells Claude to lead with the carry-to-vol ratio and an overall assessment. That assessment uses a three-level scale: attractive, moderate or unattractive.

**2. Move to the tables.** Detailed supporting data comes after the headline. It covers spot and forward pricing, the carry term structure, a snapshot of the volatility surface and historical context.

**3. Look closely at the term structure table.** A tenor is the horizon of a forward, and this table shows how carry varies from one tenor to the next. Claude builds it by calling `fx_forward_curve` for the pair in two stages, first list and then calculate. Tenors run from ON (overnight) through 1Y, and each is presented with forward points, annualized carry and cumulative carry.

**4. Find the sweet-spot tenor.** Identifying it is part of the curve step, and it can be compared with the target tenor that was requested.

**5. Consult the companion material for background.** For domain knowledge on carry frameworks and risk metrics, the command refers to the fx-carry-trade skill. For the tools available to the command, it refers to CONNECTORS.md.